Two agent runs for a campground reservation site have no spending ceiling right now. The first was launched without one. The second had one, which a teammate lifted last week. The lead developer wants both capped before the holiday weekend.

Neither existing session can be capped. In Claude Managed Agents (beta header `managed-agents-2026-04-01`), a session `budget` is create-only: it is added in the body of `POST /v1/sessions` or not at all, which rules out the first run. The second is ruled out because posting `{ "budget": null }` to `/v1/sessions/$SESSION_ID` is one-way, and a removed budget can never be re-added.

To get a hard cap, she creates new sessions whose creation request includes the object below, where `"2500"` is cents, or $25.00:

```json
"budget": { "type": "limit", "max_list_cost": { "amount": "2500", "currency": "USD" } }
```

When a capped session needs more room later, she can raise the amount and leave the budget in place.